On his first week at a research nonprofit, Omar hears from a teammate, "I sent you the Claude add-on I built for our reports." He opens Claude and wonders where something passed along by a coworker would show up.

He should go to the Plugins page in Claude and look under "Shared with you." Plugins that colleagues have shared with a user are listed there. The screenshot in Anthropic's changelog entry "You can now share plugins" shows this view, with two plugins under "Shared with you," shared by Theo and Mila.

The teammate was able to share it because Claude Team and Enterprise plans let a user share a plugin they uploaded or created with specific people in their organization, the same way skills are shared.